**`complianceReviewItems.get`**

`complianceReviewItems.get` is a Google Cloud IAM permission for the Safety Cases API on Claude Models on Google Cloud (Anthropic managed). It lets the holder read the prompts and responses of flagged messages through one route:

```
GET /v1/compliance/review/items/{id}
```

Although it is a `get` permission, `roles/claude.viewer` does not have it, and neither does `roles/claude.user`. The only predefined role that includes it is `roles/claude.admin`.